A sales analyst wants a weekly snapshot showing every team, who leads it, who belongs to it, and which people have not been placed on any team yet. Nothing needs to change; she only needs to look. For Zoom Revenue Accelerator, the granular-scopes reference in the Zoom plugin (Anthropic's knowledge-work-plugins repository) splits those reads across five OAuth scopes, the permission strings tied to each endpoint:

```
zra:read:team_list:admin              List Account Teams
zra:read:team:admin                   Get Team Detail
zra:read:team_members:admin           List Team Members
zra:read:team_managers:admin          List Team Managers
zra:read:unassigned_team_users:admin  List Unassigned Team Users
```

Each endpoint has its own scope, so a snapshot that calls all five endpoints draws on all five strings. All of them carry the `:admin` suffix.